A finance reviewer checking a Google Cloud estimate for high-speed Claude Opus 5.6 output should first ask which company manages the offering. If Anthropic does, its published fast mode rates of $8 input and $40 output per million tokens are valid, and the product is Claude Models on Google Cloud (Anthropic managed). If Google does, the number has to come from Google Cloud's pricing, because Google Cloud sets fast mode prices on Claude Models on Google Cloud (Google managed).